**Troubleshooting: the Verification Portal took the application, but the organization may not be able to use EFS**

*Situation.* A company submitted an application for Enterprise Frontier Safeguards (EFS, in beta) in the Verification Portal, Anthropic's site for program applications, and assumed that a successful submission proved eligibility.

*Explanation.* The portal can accept an application from an organization that is unable to use what it applies for. The limits are best checked before applying, and they are also the things to review now.

*HIPAA readiness.* An organization that has HIPAA readiness turned on cannot get EFS.

*Protected health information (PHI).* On Claude Platform, Claude Platform on AWS and Claude Models on Google Cloud (Anthropic managed), accepting the terms grants EFS access only to organizations that do not process PHI. Holding a Business Associate Agreement (BAA) with Anthropic leaves this limit in place. For a company with a BAA, EFS is also not currently available on Amazon Bedrock or Claude Models on Google Cloud (Google managed).

*A BAA together with Legacy Zero Data Retention (ZDR).* A company with both should use EFS in a new organization. It should not confirm that its current organization is free of PHI, whether in the Verification Portal or through its account team.

*Other access programs.* Some Anthropic access programs cannot be combined with EFS. Tell your Anthropic account team or Anthropic support which programs your organizations use. The Cyber Verification Program is one that can be combined with EFS.